One invoice arrives from the supply house, and a roofer realizes it covers shingles for three different customers' houses. According to the coding rules of the ap-processor skill in Anthropic's small-business plugin, a single supply-house invoice covering several jobs is normal in the trades and is the most common source of bad margin data. The rules give Claude two ways to split it. When the lines carry job references, Claude splits by line, and many suppliers do print the job name or purchase order number on each line. When the owner gives an allocation, Claude splits by that and records it, so the same vendor gets the same treatment next time. If the roofer's invoice names a street on every line, each line goes to that job.